**Q: I learn by executing code, not by reading tips. Does Anthropic have something on Claude API response times that I can run myself?**

Yes. The Claude Cookbook has a notebook titled "latency optimization on the Claude API," and it's runnable. You'll find it here:

https://platform.claude.com/cookbook/latency-optimization-latency-optimization

Working through it, you build a latency eval for a sample agent. Latency means the time the model takes to process a prompt and generate an output, and an eval is a test that measures it. The subject of the notebook is its sample agent. If you later want measurements from your own application, the Claude API skill offers `/claude-api latency-optimize`, which you run in Claude Code.